**Q: My teammates sign in fine, but customers get "Can't sign in to" our app on Claude's approval page. What's different?**

Your OAuth app's **Who can link** setting is probably limited to your organization. In the Sign in with Claude beta, people outside your Claude Console organization then see that message.

The fix is to open the app to other people, and the outcome depends on approval. If Anthropic has approved the app, anyone can sign in after a few minutes. If it hasn't, only test users can sign in until it does. In that second case, members who aren't test users lose sign-in when you open the app, though you can add up to 10 as test users in the same save.